A stopped run on a hard mathematics problem can continue where it left off instead of starting over, provided the problem has not changed. The signal is a state.md file already present in the run directory. After checking that the stored problem.md matches the problem just supplied, the session reads the recorded phase and carries on from it, leaving problem.md untouched and skipping any step that has already produced its output files. This is how the `/math-proof:siege` skill in the math-proof plugin for Claude Code resumes work.